The guarded setup pattern for Claude Managed Agents (beta) confines `agents.create()` to a setup script or a conditional block. In Python outline:

```python
if agent_id is None:
    ...  # call agents.create() and persist the returned ID

...  # every run: load the ID and call sessions.create()
```

The returned ID is persisted in a config file, an environment variable or a secrets manager. Each run then loads it and starts a session against the existing agent.